Skill and plugin scanning, the Enterprise-plan check that Claude runs on third-party skills and plugins when they are uploaded or edited, does not hold on to the copy it examines. Once the scan finishes, the scanned copy is deleted. Two things remain afterward: the scan result (pass, warn, or fail) and basic metadata. The feature is available in Claude, Claude Cowork, and Enterprise plugin marketplaces.